Discovery, filters and deep links back into the Chattermill app are the three subjects addressed by one component of the Chattermill plugin in the Claude marketplace. That plugin connects an AI agent to Chattermill customer feedback and also contains the Chattermill MCP server. The component dealing with those three subjects is a skill, and its name is chattermill-best-practices.